# Reference card: hard limits of programmatic tool calling

Programmatic tool calling on Claude Platform lets Claude's code invoke tools from inside a code execution container. It needs tool version `code_execution_20260120` or later; Claude Haiku 4.5 accepts those versions but does not support the feature. A tool's `allowed_callers` field states who may call it, with `"direct"` meaning Claude itself rather than its code.

**Tools that code cannot call**

| Tool | Status |
| --- | --- |
| Any tool provided by an MCP connector | Unavailable programmatically |
| Computer use toolset, `computer_toolset_20260801` | `allowed_callers` takes `"direct"` only |
| Browser use toolset, `browser_toolset_20260801` | `allowed_callers` takes `"direct"` only |

**What a reply may contain**

| Situation | Text block after results | 
| --- | --- |
| Programmatic calls are pending | Not allowed; send `tool_result` blocks exclusively |
| Regular client-side tool calls | Allowed |

A valid block for a pending programmatic call looks like this, inside a `user` message:

```json
{
  "type": "tool_result",
  "tool_use_id": "toolu_01",
  "content": "[{\"customer_id\": \"C1\", \"revenue\": 45000}]"
}
```

Its `content` has to be a string or `text` blocks. A custom tool that answers a programmatic call with an image or a document block has that content rejected, as does one using any other block type.

**A duty left to the developer**

Meeting the format rules does not make a result safe. User-defined tools hand strings to the running code, and a string can carry anything, including a code snippet or an executable command that the execution environment might process. When a tool relays data from outside sources or accepts user input, validate what it returns, because output that ends up interpreted or run as code opens a path to code injection.